**Q: My Zoom webhook endpoint is getting events for meetings I never asked about. Am I right that the Zoom plugin's example skips those but still answers 200?**

Yes. Zoom webhook subscriptions are account-level, according to the Zoom plugin's guide "Retrieve Meeting Details and Subscribe to Events", so events arrive for all meetings in the account. Its webhook example marks filtering as critical. The handler reads the meeting ID with `String(payload.object.id)` and looks it up in `trackedMeetings`, the Set of meetings the server has been asked to follow. An event for any other meeting is ignored, and the response is still HTTP 200.

```javascript
const meetingId = String(payload.object.id);

// CRITICAL: Filter events - only process tracked meetings
if (!trackedMeetings.has(meetingId)) {
  console.log(`⏭️  Ignoring event for untracked meeting ${meetingId}`);
  return res.status(200).send();
}
```